Does an eval resemble what a Claude API application faces in production? Answering takes two comparisons. First, a few cases are set beside real traffic to see whether they look alike. Second, the structure of the exchanges is examined, because one-turn tests miss what emerges only in long conversations or agentic runs, and those longer tests miss what emerges only in one turn. Claude Platform's eval health checklist combines both in the check called "realistic distribution and interaction shape."